# What Claude Code sends and requests: changes in version 2.1.273

A coding tool exchanges information with several parties. Claude Code 2.1.273 adjusted three of these exchanges, and each adjustment has a different trigger.

The first concerns LLM gateways, the services that some organizations route model requests through. The release defined five new request headers for them:

```
x-claude-code-request-class
x-claude-code-agent-type
x-claude-code-prev-tool-durations
x-claude-code-compaction
x-claude-code-context-compacted
```

These headers are opt-in. A user or organization turns them on by setting `CLAUDE_CODE_GATEWAY_HINT_HEADERS=1`.

The second concerns the reports that users file with the `/bug` and `/feedback` commands. Such a report includes material from the last API request, and version 2.1.273 narrowed that material to model-behavior params. Three things fall in that category: the model, the system prompt and the tools. Two things were dropped from the reports, namely request metadata and any `CLAUDE_CODE_EXTRA_BODY` fields.

The third concerns authentication. When a person signs in with a Claude account, Claude Code 2.1.273 also requests access to that person's claude.ai plugins.

The three changes move in different directions. Gateways can receive more headers, but only after the opt-in variable is set. Bug and feedback reports carry less of the last request than they did before. Claude account sign-in asks for additional access, covering plugins on claude.ai.